**If we install Anthropic's financial services plugins, do we get FactSet and PitchBook data for free?**

Don't count on it. Anthropic's financial services plugins add finance skills and connectors for data providers, but Anthropic's guide "The AI investment firm" cautions that each provider may require its own subscription. The providers it names as examples are FactSet, S&P Global, LSEG, Morningstar, PitchBook, and Moody's. A connector links Claude to a provider, and access to that provider's data can still depend on the firm's subscription, so check each one you plan to use.